**I'm the only person who'll ever use this. Do I need to add my own number to the iMessage plugin's allowlist so Claude gets my texts?**

You don't. In the iMessage channel plugin for Claude Code, self-chat always bypasses the access gate. Self-chat means texting yourself from any device signed into your Apple ID, and those messages get through regardless of who is on the allowlist.

For a setup with nobody but you, the default is already correct: the `allowlist` policy with an empty list. The plugin's `/imessage:configure` skill handles this case explicitly. When it asks who besides you should be able to text through the channel and the answer is "Nobody, just me", there is nothing further to change.